The Hostinger Connector is a plugin listed in the Claude plugin marketplace. It lets a user deploy, manage and monitor Hostinger services directly from Claude Code, without leaving the coding environment. Its listing names eight service areas that it covers: Websites, Domains & DNS, Ecommerce, Email, Email Marketing, WordPress, Subscriptions & Payments, and VPS.